**Where project knowledge belongs in Claude Code**

Suppose Claude needs to know how a repository is organized, which commands it uses, and what conventions the team follows. An output style, which controls the role, tone, and format of Claude's responses in Claude Code, isn't the right place for that information. What's needed is something that describes the codebase and stays in place whichever style is active. Claude Code provides this through CLAUDE.md.